# Decision guide: choosing how a Claude Cowork plugin lands

A plugin is a bundle of Claude Cowork skills. When the owner of an organization's private marketplace, the admin-managed catalog of company-approved plugins, publishes one, that owner chooses among three options: **Available to install**, **Installed by default** and **Required**. Two questions separate them.

**Does everyone need to run this the same way?**
If so, choose Required. A Required plugin is installed and stays on, so users cannot turn it off. The option is useful for things like compliance checks, where the whole organization has to follow one procedure.

**If not, should people have it without taking any action?**
Choose Installed by default when the answer is yes. Everyone in the organization already has the plugin installed, and anyone who does not want it can turn it off.

Choose Available to install when people should opt in. The plugin appears in the company Directory, and each person installs it only if they want it.

| | Installed from the start? | What the user decides |
|---|---|---|
| Available to install | No | Whether to install it |
| Installed by default | Yes | Whether to turn it off |
| Required | Yes | Nothing, because it stays on |

Installed by default and Required look alike at first, since both arrive already installed. The difference is the off switch, which only Installed by default leaves with the user.

The plugin's builder does not make this selection. It is made by the marketplace owner at the moment of publishing, so a builder with a preference should raise it during the hand-off.